**Letting a service account work in a team's workspace**

*Service account exists. How do I get it into our workspace? Python SDK, Claude Admin API.*

Call `service_accounts.workspaces.add()` with the account's ID, the workspace ID and the workspace role you want it to hold:

```python
grant = client.beta.organization.service_accounts.workspaces.add(
    service_account.id,
    workspace_id=workspace.id,
    workspace_role="workspace_developer",
)
print(grant.workspace_role)
```

A service account is the organization's non-human member for CI jobs and backend services, and it holds workspace roles as a person does. The client must be authenticated with the `org:admin` OAuth token, because an Admin API key is rejected on service account endpoints. If you created the account seconds ago, this call can briefly return 404, so catch `anthropic.NotFoundError`, wait, and try again. The `client.beta.organization` namespace needs `anthropic>=1.1.0`.